`/dev-agent-doctor` is a command included in the Workday Developer Agent plugin for Claude Code. It checks three things: the install of `wdcli` (the Workday Developer CLI), the user's sign-in, and the IDE extension. The plugin's listing names it as the command to run if Workday Developer Agent, Workday's agent for developing Extend apps, isn't reachable.

```
/dev-agent-doctor
```